ZDR, short for zero data retention, is something Claude's browser use tool is eligible for, though restrictions apply to Covered Models. Browser use is a client-side tool: the developer's application runs the browser in which Claude navigates, reads, and interacts with webpages. Anthropic does not run the browser actions and does not retain page content beyond standard API handling.